**Q: I'm new to leading AI adoption for our sales team. Is there a way to tell how far along we are with Claude and what comes next?**

Anthropic's guide "Building an AI-native revenue organization," published September 15, 2026, includes a maturity model for this purpose. A maturity model describes progress as a series of levels. The one in the guide shows two things: where a sales organization stands today, and what it takes to reach the next level. It sits alongside the guide's other material on rolling out Claude across sales, which includes the setup decisions to make before a pilot, a three-phase rollout plan, and a way to measure return on investment.